**Finding the LOINC code for a vital sign**

Systolic blood pressure is coded `8480-6` in LOINC, and diastolic blood pressure is `8462-4`. A heart rate takes `8867-4`, a body temperature takes `8310-5`, and oxygen saturation, also written SpO2, takes `2708-6`. These five values make up the list of common LOINC vital-sign codes in the fhir-developer skill, the guide to FHIR API development in Anthropic's Claude for Healthcare plugin (anthropics/healthcare repository).